**Keeping approval gates in an autonomous Claude Fable 5.1 agent**

Suppose a release agent built on Claude Fable 5.1 should work unattended but must pause before publishing a package or merging to the main branch. The autonomy block, a system prompt addition that discourages needless permission questions, can hold those gates.

1. **Copy the opening unchanged.** The statement that the user is not watching does much of the work, so leave its wording alone.
2. **Add one sentence of your own after it** that names the confirmations. The last of the three sentences below is the product's addition:

```text
You are operating autonomously. The user is not watching in real time and cannot answer questions mid-task, so asking 'Want me to…?' or 'Shall I…?' will block the work. Stop for confirmation before publishing a package or merging to the main branch.
```

3. **Keep the stops that the block already defines.** It has the model go ahead with reversible steps that follow from the request and halt for destructive ones or for scope changes the user must decide. When a user is only asking a question, describing a problem or thinking out loud, it calls for findings and no fix until one is requested.
4. **Keep the evidence check.** Before a restart, a delete, a config edit or another command that alters system state, the model is told to confirm that the evidence backs that exact action, since a symptom resembling a known failure can have another cause.
5. **Add the companion "Delivering work" block.** It turns unrequested cleanup, documentation and edits to files outside the task into end-of-task suggestions, and it requires a go-ahead for risky or destructive actions and for anything clearly beyond the request.
6. **Test with vague requests.** The autonomy block can reduce how often Claude Fable 5.1 asks for clarification, so judge that cost on your own tasks.